Using aiohttp with v1 of the Anthropic Python SDK takes a single line in a project's requirements: the `anthropic` package with its `aiohttp` extra. A separate dependency that a `0.x` project may have carried for this purpose is no longer needed after the migration to v1. When reviewing requirements during the upgrade, keep `anthropic[aiohttp]` and delete the line for `httpx_aiohttp`.

```text
anthropic[aiohttp]
```